**Planning a backup script that downloads Skill versions, on Microsoft Foundry. Feasible?**

*It would call `GET /v1/skills/{skill_id}/versions/{version}/content`.*

Not on Foundry: that skill version download endpoint is unsupported there. Foundry has a second condition as well, which is that Agent Skills work only with Hosted on Anthropic deployments. Within those limits, the feature is stable on Foundry.

Agent Skills, folders of instructions, scripts, and resources that extend Claude, are also stable on the Claude API, Claude Platform on AWS, and Claude Models on Google Cloud (Anthropic managed). Whichever route you take, you need credentials either for the Claude API or for a cloud platform that offers Skills, along with the code execution tool in the request.